**Q: Which endpoint do the data handling terms for Claude's mid-conversation system messages actually cover, and what are those terms?**

They cover `/v1/messages`, the Messages API endpoint, when the request includes messages with `role: "system"`. Such a message adds a system instruction partway through a conversation, leaving the top-level `system` field and the cached prefix unchanged.

Two terms apply. The feature is HIPAA eligible. It is also eligible for zero data retention, though restrictions apply to Covered Models. Technically, these messages are a request-shape capability that uses the standard inference path, with nothing stored server-side after the response. The feature itself is available on select models only.